**Is there going to be SDK support for MCP file inputs, or will I have to hand-roll everything from the spec text?**

Reference implementations are part of the Model Context Protocol (MCP) File Uploads Working Group's scope. They comprise SDK types and helpers for `FileInputDescriptor` (the descriptor for declaring a file input), data URI encoding, and a sample host flow that demonstrates invoking the file picker and substituting the value. Read these as planned deliverables and not as shipped features: they are tied to SEP-2356, "Declarative file inputs", which the charter listed as a draft when it was last changed on 2026-10-21. A TypeScript SDK reference implementation is on the work list, followed by one in a second Tier-1 SDK.